**Timeline of one query through the Snowflake SQL API v2**

The sequence below follows the endpoint reference of the snowflake-api skill in Anthropic's claude-tag-plugins repository.

**Submission.** The client sends `POST /api/v2/statements` with a `requestId`, a UUID query parameter. The ID belongs on this first attempt because POSTs are not idempotent by default.

**Warehouse start.** If the warehouse is suspended, the first query auto-resumes it, and the resume brings a 60-second minimum charge. Billing is per second while the warehouse runs, and later queries on the running warehouse do not each pay the minimum again. `XSMALL` is the size the reference prefers for metadata or small scans.

**A retry.** When the POST must be resent, the client repeats the `requestId` and adds `retry=true`. Snowflake dedupes against the request ID for 24 hours.

**The outcome.** Success returns `200` with data. A `422 Unprocessable Entity` means a well-formed request whose statement failed, for example on a syntax error, a missing object or denied permission on a table. The explanation is in `message` and `sqlState`, which should be read instead of retrying blindly.

**A repeat query.** The identical query from the same role hits the result cache, which is free and uses no warehouse time. To get fresh data, the client changes `USE_CACHED_RESULT` from its default `"true"` to `"false"`.

**Idle period.** The warehouse auto-suspends after it has been idle.

**After 24 hours.** Result retention ends. A `GET /api/v2/statements/{handle}` now returns `404`, and reproducing the result requires running the SQL again.